**`CLAUDE_CODE_ENABLE_TODO_TOOLS` and `disableAutoMode`**

`CLAUDE_CODE_ENABLE_TODO_TOOLS=1` keeps the to-do list in Claude Code after a move to Sonnet 5.6, which otherwise turns it off. Version 2.1.354 (December 21, 2026) changed `sonnet` and `opusplan` to Sonnet 5.6 in most Amazon Bedrock regions (previously 4.5) and on Claude Platform on AWS (previously 4.6).

```
CLAUDE_CODE_ENABLE_TODO_TOOLS=1
```

`disableAutoMode`, set to `"disable"`, stops a second change from that release: terminal and VS Code sessions moved to Sonnet 5.6 on Amazon Bedrock start in auto mode if no mode is set.